**Notion connector is down. Does social-content-engine reset my calendar's home?**

It does not. The social-content-engine skill in Anthropic's Small Business plugin records where the owner views the calendar in a `Home:` line at the top of `content-calendar.md`. When that line names Notion or Trello and the connector is not available during a run, the skill gives Claude three jobs: keep the file current, deliver the artifact view of the calendar (the default home), and say that the named home was skipped and why. Claude is also told not to clear the line. Your Notion choice therefore stays recorded in the file, and Claude reads it first on the next run as usual.